**`anthropic-beta: ce-connectors-2026-09-16`**

The beta header value `ce-connectors-2026-09-16` is required on every call to the Claude API's Get Connector Request endpoint, `GET /v1/organizations/connector_requests/{directory_connector_id}`. It is sent like this:

```
anthropic-beta: ce-connectors-2026-09-16
```

Leaving it out produces a `404`, exactly the response a caller would get if the endpoint did not exist. The endpoint retrieves the gathered member requests for one directory connector and belongs to the Connectors API, a beta API that only Claude Enterprise organizations can use.